**Q: The little lightning icon in Claude Code went gray and responses slowed down. Did something break?**

Nothing broke. A gray `↯` icon means you hit the fast mode rate limit and fast mode is in cooldown. Fast mode has its own rate limits, separate from those for standard speed; for Console organizations, the Claude Platform's rate limits page describes them.

On reaching the limit, Claude Code falls back to standard speed automatically, and you keep working at standard speed and standard pricing. Once the cooldown expires, fast mode switches back on by itself, with no action from you.

If you'd prefer that fast mode be off instead of waiting out the cooldown, run `/fast` again to disable it manually.